**Q: Everything we run is triggered by webhooks from Claude Managed Agents. Before I approve enabling async tools on new sessions, what extra plumbing should I plan for?**

Plan for a second way to see events. With async tools, a session remains `running` while other work can continue, so the `session.status_idled` webhook might never fire for a tool call that needs your answer. A service that only listens for webhooks can miss that call.

Either of two additions closes the gap:

1. Keep an event stream open for the session and answer calls as their events arrive.
2. List the events of sessions whose status is `running`, and answer the waiting calls you find.

This applies only to sessions created with `async_tools={"type": "enabled"}`; no session update turns the setting on later.